A graduate student has 130 article addresses for a literature review and dreads approving each one by hand. She works in a Cowork task that runs on her computer, in **Manual** mode.

She can paste the addresses into her message. In Manual mode, Claude fetches links that you type or paste without asking, as long as they are in the message box when you send. The limit is 100 links in each message, so she sends 100 in one message and the remaining 30 in a second.

One exception matters: if an app or a web address put the text in the message box, Claude asks about its links. This applies to the latest Claude Desktop version; earlier versions and cloud tasks can differ, and deployments with an organization's own model provider follow admin settings instead.